An investor looking at tools for the film business asks a simple question: is anyone actually using AI-generated screenplay analysis, and did better output translate into sales? Anthropic's case study on Jumpcut offers figures for ScriptSense, Jumpcut's Claude-powered product. It says the higher quality of script coverage after integrating Claude enabled Jumpcut to close several key enterprise deals. At the time of the case study, users at 200+ companies were using ScriptSense and had saved 35,000+ hours of script reading. A creative executive at a leading production company is quoted as saying, "ScriptSense gives me a superpower — it helps me kiss all the toads to find the diamond in the rough".